Anthropic's article "Multi-agent coordination patterns: Five approaches and when to use them" (April 10, 2026) gives one overall recommendation for choosing how agents should work together: start with the simplest pattern that could work, watch where it struggles, and evolve from there. Anthropic reports having seen teams choose patterns "based on what sounds sophisticated rather than what fits the problem at hand."